Lower accuracy on a tool-free ranking task, even after the system prompt was told to think first, is a sign to check the thinking type sent to Claude Sonnet 5.5. With `between_tools`, the model's lowest thinking setting, a request that declares no tools gets no thinking ahead of the reply, so the think-first sentence is ignored in effect. For requests of this kind that require several steps of working out, move off `between_tools` and send them with adaptive thinking.